Another project already occupies the usual local port on a hobbyist programmer's machine. He also wants to try a different model and to let a friend connect from elsewhere. The Chat SDK × Claude Managed Agents quickstart (`managed-agents/chat-sdk` in the anthropics/claude-quickstarts repository) has an optional `.env` variable for each wish.

`PORT` sets where the server listens. It defaults to `3000`, and the chat UI is served from the same port. `QUICKSTART_MODEL` overrides the agent's model and is applied by `npm run setup` and `npm run update-agent`, so for an existing agent he runs the latter. `HOST` is the bind address, with default `127.0.0.1`. It carries a condition: he should set it to `0.0.0.0` only after replacing the demo `getUser`, the auth function in `src/bot.ts` that trusts every caller.